**Q: Why do my new Claude Code sessions keep opening on Opus 5.5 when Opus 5.6 is out? I have fast mode on, if that matters.**

Fast mode is the likely reason. Claude Code 2.1.354, released December 21, 2026, changed new sessions that have fast mode on to stay on Claude Opus 5.5 wherever Claude Opus 5.6 can't run fast. The change covered sessions in the terminal and in VS Code.

You are not locked in. Open the model menu and pick Opus 5.6 to switch. The hold on Opus 5.5 applies only when both conditions are true: fast mode is on, and Opus 5.6 can't run fast where you are using Claude Code.